# Decision guide: which Claude Code control fits the need?

Claude Code's January 2026 releases introduced several controls of different kinds: settings, an environment variable, a value syntax and a slash command. Start from the goal.

**"Plan files should be stored somewhere else."** Choose the `plansDirectory` setting, added in 2.1.9 (January 16, 2026) to customize where plan files are kept.

**"Messages like 'Cooked for 1m 6s' are distracting."** Those are turn duration messages. The `showTurnDuration` setting was added in 2.1.7 (January 14, 2026) to hide them. That version also let users give feedback when accepting a permission prompt.

**"MCP tool descriptions should not be deferred."** Version 2.1.7 made MCP (Model Context Protocol) tool search auto mode the default for everyone. Descriptions exceeding 10% of the context window were deferred and found through the MCPSearch tool, which reduced context usage. The release's way to disable this was to list `MCPSearch` in `disallowedTools` in settings.

**"Deferral is fine, but at another threshold."** Use the `auto:N` syntax from 2.1.9 rather than disabling the feature. N is the context window percentage, and it ranges from 0 to 100.

**"The team isn't ready for the new task system."** That system, with dependency tracking among its capabilities, shipped in 2.1.16 (January 22, 2026). Version 2.1.19 (January 23, 2026) added the environment variable `CLAUDE_CODE_ENABLE_TASKS`; a value of `false` kept the old system, temporarily.

**"The shortcuts don't suit my workflow."** Run `/keybindings`. Version 2.1.18 (January 23, 2026) made keyboard shortcuts customizable, including per-context bindings and chord sequences.